**Using one Google provider twice in Claude Tag**

An admin can connect the same workload identity provider more than once in Claude Tag's federated agent access, either by giving the new connection different hosts or by placing it in another bundle (a group of connections attached to channels). Different providers or service accounts don't excuse an overlap within a bundle. If one connection lists `*.googleapis.com`, it claims every subdomain and leaves only bare `googleapis.com` outside that wildcard. The rule is that each host under **Allowed hosts** belongs to at most one Google Cloud connection per bundle.